Balances typically show up in Tres Finance within a few minutes of starting a commit, its on-chain data collection job, and a full collection can run longer depending on how many wallets are involved and how long their history is. That estimate comes from the TRES Finance plugin's `tres-data-collection-commit` skill for Claude Code. The wait exists because the call only puts the job in a queue and returns before collection finishes, handing back a `commitId` that the user or another skill can use for a later status check. The asynchronous call is the `triggerCommit` GraphQL mutation.